**Q: I set `CLAUDE_CODE_SUBAGENT_MODEL`, which overrides every subagent's model, yet one of my agents uses the model from its own definition. Is this a bug?**

No, the behavior you remember was changed. Claude Code 2.1.251 (August 28, 2026) made `CLAUDE_CODE_SUBAGENT_MODEL` set the default subagent model rather than override everything. An agent definition's `model:` and an explicit per-spawn model took precedence over the variable from that release.

If you want the variable to win, Claude Code 2.1.257 (September 1, 2026) added `CLAUDE_CODE_SUBAGENT_MODEL_FORCE`. It applies `CLAUDE_CODE_SUBAGENT_MODEL` (or the main model) to every subagent and ignores per-spawn and agent-definition model overrides.